**A workspace you need even without customer tokens**

You might plan never to send a request with a customer's own OAuth access token, and so expect to skip choosing where such requests run. Claude Platform's Linked billing beta asks every new app for that choice anyway. Requests carrying a customer's token run in one workspace, and it belongs to your organization. The app calls it the default workspace, and the setting that records it is `connection_token_workspace_id`.